`client.beta().agents().create()` is the required first step, ahead of any session, when using Claude Managed Agents (beta) through the Anthropic Java SDK. It creates the agent, the object on which model, system prompt and tools are set. A session needs an agent that already exists, so the later `client.beta().sessions().create` call refers to it, for example with `.agent(agent.id())`.